**Can someone show a sample payload for a finished grading round in Claude Managed Agents? I want to log token counts.**

In Managed Agents (beta), the grader that scores an outcome against your rubric reports each finished iteration as a `span.outcome_evaluation_end` event:

```json
{
  "type": "span.outcome_evaluation_end",
  "id": "sevt_01jkl...",
  "outcome_evaluation_start_id": "sevt_01def...",
  "outcome_id": "outc_01a...",
  "result": "satisfied",
  "explanation": "All 12 criteria met: revenue projections use 5 years of historical data, ...",
  "iteration": 0,
  "usage": { "input_tokens": 2400, "output_tokens": 350, "cache_creation_input_tokens": 0, "cache_read_input_tokens": 1800 },
  "processed_at": "2026-03-25T14:03:00Z"
}
```

For your logs, read the `usage` object, which has four fields: `input_tokens`, `output_tokens`, `cache_creation_input_tokens` and `cache_read_input_tokens`. Storing `outcome_id` and the 0-indexed `iteration` with them tells you which grading round each record belongs to. The sample shows a first iteration that met the rubric.